A developer building a language-tutoring product reviews long lesson transcripts from a Claude Managed Agents session. He would rather read and respond in a browser window than in a terminal.

Adding `--web` to the ant CLI's connect command (version 1.32.0 or later) does that:

```bash
ant beta:sessions connect sesn_011CZkZAtmR3yMPDzynEDxu7 --web
```

The CLI starts a local server on `127.0.0.1` that serves the Claude Console's session viewer, prints the URL, and opens it in his browser. From that page he can send messages, interrupt the agent, and allow or deny a tool call.

If he prefers to pick the browser himself, he adds `--no-browser`, which skips the automatic opening, and pastes the printed URL within 2 minutes. The local server keeps running until he presses Ctrl+C.